**A review item for code that mixes tools and thinking**

Reviewing a pull request that adds adaptive thinking to a tool-calling Claude API application, an engineer should look at more than the tool calls. One thing to check is whether Claude's reasoning gets returned properly, since that is part of making the two features work together, for a single call or for several. The units being returned are thinking blocks, and the correct way to pass them back is covered in "Use thinking with tools" in Anthropic's cookbook.